**Cases, transcripts** is an entry under **Data retention** on the Claude Console's Workspaces page (https://platform.claude.com/settings/workspaces). For an Enterprise Frontier Safeguards (EFS) workspace on Claude Models on Google Cloud (Anthropic managed), it is where you verify case and transcript storage. Select the workspace on that page and check that the entry shows your bucket. This is part of checking the setup of EFS, which is in beta, before real traffic is sent.